A property manager named Rafael looks after twelve buildings. His first idea for an agent's long-term notes is a separate collection per building, all loaded at once, each one a single long document.

That plan runs into the memory limits that Anthropic's launch-your-agent skill gives for Claude Managed Agents. A session can have at most 8 memory stores, so twelve cannot all be attached to one session. Each store, the container for knowledge that lasts across runs, holds at most 10,000 memories. The skill also keeps memories as small, focused files, which argues against one long document per building.

These figures belong to question 7 of the skill's founder interview, which covers what an agent should remember. The skill lists them as limits to respect silently, so they shape the design without becoming an interview topic.